**I learn best by doing, and reading docs puts me to sleep. What hands-on options did Anthropic point to for learning Claude?**

As of July 2, 2024, a reference answer in the evaluation set of the Claude Cookbook guide "Retrieval augmented generation" listed two main interactive ways to learn to use Claude. One was the Claude Cookbooks. The other was the Developer Console, together with its prompt generator tool.

General documentation wasn't counted among them. In the guide's recorded run, a generated answer named the Cookbooks but pointed to documentation and a "More Resources" list in place of the Developer Console. Claude 3.5 Sonnet, acting as judge, marked it incorrect for missing one of the two tools.